Claude Code can have a credential variable and base URL of its own in the shell, and these may differ from the ones a Claude API application uses. A billed timing test launched from that shell could therefore run with settings that belong to Claude Code rather than to the application being measured. The safeguard is a credential and base URL check: before spending, name the variable and URL the run will use and confirm them against the application's config files or source code.